On Windows, an API key that was just saved for the Claude Platform `ant` CLI is not yet in effect in the terminal where it was saved. Opening a fresh terminal makes the change apply, and `ant` can then pick the key up from `ANTHROPIC_API_KEY`. The command with this behavior, and the one used to store the key on Windows, is `setx ANTHROPIC_API_KEY "sk-ant-api03-..."`.